Getting the typed object out of a structured outputs reply in the Claude Java SDK takes a short stream chain in which `text()` appears twice. The first use, inside `flatMap`, picks out the text blocks among the content. After `findFirst().orElseThrow()`, the second use hands back an instance of your schema class, such as `ContactInfo`. The chain starts from `content()` on a `StructuredMessage<T>`, the response returned when a class was passed to `outputConfig()`.

```java
ContactInfo contact = response.content().stream()
    .flatMap(block -> block.text().stream())
    .findFirst().orElseThrow().text();
IO.println(new ObjectMapper().writeValueAsString(contact));
```